# Troubleshooting Claude Code: "This session's saved conversation is no longer on disk"

**Symptom.** You open a background session's row in Claude Code's agent view, and the conversation doesn't resume. This message appears instead:

```text
This session's saved conversation is no longer on disk (it ended while the background service was off, and old transcripts are cleaned up), so there is nothing to resume. `claude rm 7c5dcf5d` removes the row; `claude respawn 7c5dcf5d` runs its original prompt again instead.
```

**Cause.** Two things happened in sequence. The session ended while the background service was off, and transcript cleanup later removed its saved conversation. A machine left off for weeks is a typical case. Opening a row like this normally resumes the saved conversation. With none left, Claude Code refuses, because the alternative would be re-running the original prompt without asking you.

**Fix.** Choose by whether you still want the task done:

- If you do, run `claude respawn <id>`. The original prompt runs again as a fresh conversation.
- If you don't, run `claude rm <id>` to delete the row.

**If the row stays after `claude rm`.** In certain kept cases, `claude rm` keeps both the row and the worktree and names the reason. A worktree holding commits that Claude Code can't confirm are saved elsewhere produces such a refusal. The output starts with `kept <id> — its worktree is still at <path>` and summarizes the unpushed commits and their branch, since deleting the worktree would lose them. Agent view marks that row `not removed` with the same reason. If no summary is possible, the detail line is `The worktree has unpushed commits`.

**Older versions.** Before v2.1.248 there was no refusal. Opening such a row re-ran the session's original prompt, which could bring a weeks-old task back into the foreground.